**Leaving a workflow run paused too long**

Pausing a dynamic workflow run in a Claude Managed Agents session (beta) is no guarantee that its clock stops. The run's lifetime might keep passing, and a run left paused can finish with `timeout_error`. A client waiting for `status_running` before clearing its paused flag would miss this, because a run that ends during a pause never sends that event first. Clear the flag on the ending as well, which is reported by `workflow_run.status_ended`.